A trivia-night question writer ran happily on Claude Opus 4 with a request template that set two sampling parameters, `temperature` and `top_p`. In August 2025 the developer prepared to move it to the newer Opus release and wondered whether the template could carry over untouched.

One edit was needed. Claude Opus 4.1 launched on August 5, 2025 as an incremental update to Claude Opus 4, with enhanced capabilities and performance improvements. On Claude Opus 4.1, a request could specify `temperature` or `top_p`, but not both. The developer had to choose which of the two parameters the trivia generator would keep and delete the other from the template used for Claude Opus 4.1. She kept `temperature` and removed `top_p`; keeping `top_p` alone would have satisfied the rule equally.